A translation service might attach the same long style guide to each Claude API request as its system prompt. To have prompt caching reuse that text, the service writes the system prompt as text blocks and marks whichever block comes last:

```json
"system": [
  {"type": "text", "text": "<glossary>"},
  {"type": "text", "text": "<style guide>", "cache_control": {"type": "ephemeral"}}
]
```

The field that sets this breakpoint is `cache_control`, with the value `{"type": "ephemeral"}`. Both blocks precede the breakpoint, so both are in the cached prefix.